The on-call dashboard of a patent-search assistant counts slow Claude requests by watching for `timeout_error`. After the team enabled Resumable Messages, the beta that lets a stopped turn continue, that counter fell to almost nothing, although some searches still end unfinished.

The dashboard is watching the wrong signal. With Resumable Messages on (beta header `resumption-2026-10-08`), a request that reaches the server timeout, which is the time the Claude API works on one request, comes back as HTTP 200 with `stop_reason: "server_timeout"`. The counter should read `stop_reason` on successful responses. It shouldn't infer a timeout from elapsed time, because this stop sometimes arrives earlier than the timeout value.

The `timeout_error` alert is still worth keeping. The API returns that error in two cases only: the request has no new output, or the API can't stop it cleanly.